**formio-angular-form**

formio-angular-form is the skill in the Form.io plugin for Claude that deals with embedding a Form.io form in an Angular application. It uses the `<formio>` component from the `@formio/angular` package. Its topics include mounting the component, the event surface, the live `Webform` instance, and change detection, both under zone.js and in zoneless Angular.